**The `aud` on my Idira SWA token doesn't mention Anthropic at all. Is that the problem, and what else should I verify before retrying the Claude API exchange?**

That needs fixing: request the JWT-SVID (the short-lived token Idira Secure Workload Access issues) with the Anthropic audience. For Workload Identity Federation, the decoded token should look like this:

| Field | Expected value |
| --- | --- |
| `iss` | The issuer URL you registered |
| `sub` | The SPIFFE ID your federation rule matches |
| `aud` | Contains `https://api.anthropic.com` |
| Lifetime (`exp` minus `iat`) | `3600` seconds or less, unless you raised the issuer's maximum |

For a wrong `iss`, `sub` or lifetime, use the failure reason on the Claude Console's **Authentication events** tab and apply the fix for it.